Marking content for caching does not guarantee that Claude stores it. When a short set of tool schemas carries `cache_control` on its last tool, but the schemas fall below the required size, nothing is written at that point, and a later request with a changed system prompt has no tools entry to read. For Claude on Google Cloud's Vertex AI, the cause is prompt caching's minimum length, which is measured on the content up to each cache breakpoint.